**Tool definitions with only three fields stay traditional**

A definition made of just `name`, `description` and `input_schema` describes a tool that the Claude API presents for ordinary direct calls. That holds even on a model that supports programmatic tool calling, such as `claude-sonnet-5-6`. Making the tool callable from code running in code execution (version `code_execution_20260120` or later) takes a fourth key placed beside those three. The key is `allowed_callers`, and omitting it is equivalent to the first line below, while the second line turns programmatic calling on:

```json
"allowed_callers": ["direct"]
"allowed_callers": ["code_execution_20260120"]
```